**What a telemetry destination update reveals**

Before and after values are available for just four settings of an updated telemetry destination in Anthropic's Compliance API: endpoint URL, traces URL, content mode and workspaces type. For other settings, the feed says only that the field changed. A header change appears as `"headers"`, and neither header names nor their values are ever logged. Any change to a traces setting appears as `"traces"`, alongside names like `"endpoint_url"` and `"state"`. These names fill the `updated_fields` array of `platform_telemetry_destination_updated`, returned by `GET /v1/compliance/activities`.